**How to get the workflow text from a Managed Agents session (Python SDK)**

Claude Managed Agents (beta) lets an agent write a dynamic workflow and execute it as a workflow run. To read that workflow, you ask the agent that wrote it to print it. The request is a paid turn in that session, so anyone doing this on another person's session should say so and have their approval first.

1. Wait until the work is done. Every run announced by `workflow_run.created` should have its `workflow_run.status_ended`, and the session should be idle with stop reason `end_turn`.
2. Send the request as a `user.message`, with the stream already open so that you receive the reply:

```python
ask = (
    "Print the workflow that you started the run with, word for word, "
    "in one code block. Do not start another run."
)
with client.beta.sessions.events.stream(session.id) as stream:
    client.beta.sessions.events.send(
        session.id,
        events=[{"type": "user.message", "content": [{"type": "text", "text": ask}]}],
    )
    for event in stream:
        print(event)
        if event.type == "session.status_idle" and event.stop_reason.type == "end_turn":
            break
        if event.type == "session.status_terminated":
            break
```

3. Check what comes back. The agent writes the workflow out again from its own context, which makes the text the agent's copy rather than a record. Compare its phase names with the ones in that run's `workflow_run.created` event, remembering that the event cuts names to 64 characters.

The Python SDK sets the `managed-agents-2026-04-01` beta header on `client.beta.sessions.*` calls automatically. One thing can defeat step 2: if the primary thread has had an `agent.thread_context_compacted` event, the agent may no longer have the workflow to print.